**Q: I've documented plenty of integrations and always listed just the features. I assume Claude for Manufacturing treats a connector's limits as a footnote too?**

It doesn't. When Claude registers a finished connector, the custom-connector skill in Anthropic's Claude for Manufacturing plugin treats what the connector cannot do as being as important as its capability. The reason is that a downstream skill, one that relies on the connector's data, needs to know what to ask for elsewhere. The same record covers refresh: whether the data is real-time, polled at an interval, or arrives on an export cadence. It also states what that refresh pattern means for anything time-sensitive that reads the data.